**`compact_20260112` on a thread with a running async call**

The `compact_20260112` edit performs compaction at a token threshold on the Claude Messages API, and a message thread (beta `message-threads-2026-08-12`, a server-stored conversation) allows it in only one form. On a thread that sends it, an async tool call may still be running at a `compaction` block. In that case, send the full conversation without `thread` but still with the `compact_20260112` edit. Keep the messages that came before the block, and pass the block back after them.